# Triage guide: sorting failures by pattern in Claude Desktop on 3P

When Claude Desktop on third-party (3P) misbehaves behind an LLM gateway, the shape of the failure narrows the cause. "Review" below means the provider's Auto mode review, whose verdicts the session has to receive and read.

**Is only one conversation broken?** If all of its messages fail and new conversations are fine, get the error text, which in Code is behind **View details** on the error card. Version 18.19841.1 or later may append `If other sessions work and this one keeps failing, start a new session.`

**Do actions show as `Blocked`?** When `Auto mode’s safety check was unavailable` or `Auto mode is unavailable` follows, the session is unable to read the review's verdicts. In the diagnostic report, the Auto mode check result to act on is `server_unrecognized_result`.

**Does the connection seem to drop?** `Connection problem` cards in Code in place of those messages, or a task that first shows `API Error: Connection lost mid-response`, mean the responses stop before any verdict arrives. Investigate streaming and timeouts.

**Does each Auto mode turn fail while new Manual Code sessions succeed?** Then the gateway, or the provider behind it, is rejecting requests that ask for the review. The built-in safety check doesn't step in after such errors. The error messages mention neither Auto mode nor **Server-side Auto mode checks**, so comparing against **Manual** mode is how you spot this case.

**Did the app refuse to enter Auto?** `Couldn’t switch to Auto.` and `Auto isn’t available for this task. Switched to Manual.` mean Claude Code can't run Auto mode for that task, for example because its model lacks support. The user chooses a supporting model, then **Auto**. On some installs these messages still say `Automatically approve` and `Manually approve`.